The raw request body is the first argument to `client.beta.webhooks.unwrap()`, the beta SDK method for verifying Claude Managed Agents webhooks. "Raw" means the content as it arrived, not JSON that was parsed and serialized again. Express `.json()` and Flask `.get_json()` lead to re-serialized JSON whose bytes differ, which breaks the MAC (message authentication code). Python code in Flask reads the body this way:

```python
event = client.beta.webhooks.unwrap(
    request.get_data(as_text=True),
    headers=dict(request.headers),
)
```